Nonprofits use a grant-writing service to draft funding applications. Short edits go through the Messages API, while full drafts run as Claude Managed Agents sessions. An outbound proxy stamps every call with the nonprofit's Anthropic-issued customer ID, and the developer assumes both paths are covered.

Only the Messages API path is. That ID belongs to a user profile, the record that lets Anthropic attribute traffic to one end customer, and it travels in the `anthropic-user-profile-id` header. Claude Managed Agents sessions ignore this header, so the usage from the full drafts isn't attributed to any nonprofit, whatever the proxy adds.

Keep sending the header on the Messages API requests. For the drafting sessions, a team that serves end customers through Claude Managed Agents should contact its Anthropic account team.